**Amazon Bedrock versus bedrock-runtime: the differences**

Amazon Bedrock and Amazon Bedrock (bedrock-runtime) both offer background compaction, the beta (`compact-2026-09-04`) that summarizes a conversation as it continues, but their model lists differ in seven places.

| Listed only on | Models |
| --- | --- |
| Amazon Bedrock (bedrock-runtime) | Claude Fable 5.2, Mythos 5.2, Opus 5.6, Opus 4.6, Sonnet 5.6, Sonnet 4.6 |
| Amazon Bedrock | Claude Mythos 5 |

On bedrock-runtime, access goes through the InvokeModel API with the beta sent in the request body.